The minimal run of nf-core/atacseq 2.1.2, as the bio-research plugin's reference in anthropics/knowledge-work-plugins gives it, uses the `docker` profile and four pipeline options: the samplesheet CSV (`--input`), the output folder (`--outdir`), the genome (`--genome`) and the read length (`--read_length`). In the example the genome is `GRCh38` and the read length is 50:

```bash
nextflow run nf-core/atacseq -r 2.1.2 -profile docker \
    --input samplesheet.csv --outdir results --genome GRCh38 --read_length 50
```